**Finding out which project tag keys an organization has**

An administrator at an eligible Claude Enterprise organization who wants to see the organization's tag keys for projects can retrieve them through the Claude Admin API. The list comes back sorted with the newest tag keys first and older ones after them. The call that does this uses the HTTP method `GET` on the path `/v1/organizations/apps/project_tag_keys`, and its name is List Project Tag Keys. It is a beta feature, so each call has to carry the `ce-project-tags-2026-10-09` beta header.